**`"stream": true` and `:streamRawPredict`**

These two identifiers are the streaming mechanisms of the two Claude offerings on Google Cloud. The first is a request body field, used by Claude Models on Google Cloud (Anthropic managed):

```json
"stream": true
```

The second, `:streamRawPredict`, is a separate endpoint. Claude Models on Google Cloud (Google managed) streams responses when you call that endpoint.